To report the first place where two consecutive requests differ, the Claude API needs a record of the earlier one. It keeps a lightweight record under the response `id`, provided the request included a `diagnostics` object. A later request points to it through `diagnostics.previous_message_id`. The API then computes the same kind of record for the newer request, checks one against the other, and returns the outcome in the response's `diagnostics` object. These records are called fingerprints, and the feature built on them is cache diagnostics.